Dev left an office job to sell vintage cameras online. He is the buyer, the photographer, the shipper and the marketer, and there is nobody across the desk to talk a decision through with.

Shopify had shops like his in mind with Sidekick, its Claude-powered commerce assistant. Andrew McNamara, Shopify's Vice-President & Head of Machine Learning, described Sidekick in Anthropic's case study as "a co-founder" that merchants can lean on. He considered it particularly valuable for small shops just getting into commerce, which typically have only one employee. McNamara also reported that many merchants Shopify had talked to said Sidekick "feels like a lifeline for small businesses." A merchant in Dev's position finds Sidekick on logging into the Shopify dashboard and can bring it questions there.